Code that handles a raw YUV420 frame from the Zoom Video SDK can read five values from it: a width, a height, and separate Y, U and V buffers. The buffers are `char*` values returned by `GetYBuffer()`, `GetUBuffer()` and `GetVBuffer()`, and the size comes from `GetStreamWidth()` and `GetStreamHeight()`. In the Zoom plugin's Linux architecture guide, all five methods are called on `data`, a pointer to a `YUVRawDataI420` object.

```cpp
char* yBuffer = data->GetYBuffer();
char* uBuffer = data->GetUBuffer();
char* vBuffer = data->GetVBuffer();
int width = data->GetStreamWidth();
int height = data->GetStreamHeight();
```